# Review: proxy and git flags for a Claude Code runner deployment

The change under review configures a Claude Code self-hosted environment (public beta, Team and Enterprise plans) in which an orchestrator starts runners, the processes that host sessions. The egress proxy wants a `Proxy-Authorization` header with a token that rotates too fast for the proxy URL. The proposed settings are:

```text
Image: Git 2.30

self-hosted-runner orchestrator flags:
  --proxy-authorization-file /run/proxy/token

Runner environment:
  HTTPS_PROXY=http://proxy.example.com:8080

Runner flags:
  --proxy-authorization-command /opt/bin/mint-token
  --proxy-authorization-file /run/proxy/token
  --nested-model-access
  --configure-git
```

**What is right.** `HTTPS_PROXY` holds the plain proxy URL, and a flag tells the runner where the header value comes from. Please confirm that the image carries Claude Code v2.1.238 or later, since both proxy-authorization flags require it.

**Blocking: orchestrator flag.** `self-hosted-runner orchestrator` refuses to start when given either proxy-authorization flag or its environment variable. The flag belongs on each runner the orchestrator launches, so delete it here.

**Blocking: both flags on the runner.** The runner exits before touching the proxy or the control plane when the command flag and the file flag are both present. Keep one. Moving the other into its environment variable will not help, as that still counts as both.

**Blocking: `--nested-model-access`.** It is incompatible with either proxy-authorization flag. Turn it off, or give up the proxy-authorization flag.

**Blocking: Git 2.30.** SSH commit signing under `--configure-git` needs Git 2.34 or later. Version 2.30 also falls short of the 2.32 that `--use-anthropic-git-proxy` would require, though it clears the 2.29 needed to resume sessions from branches pushed by `--push-outcome-on-release`. Git 2.24 is enough only when all three are omitted and you manage git identity yourself.